Claude Fable 5 posted about a 20% relative gain in accuracy on Hebbia's question-answering and citation test over financial documents, as reported on claude.com on July 13, 2026. Joe Renner, the Hebbia researcher who runs each new Claude model against the finance company's benchmark, had not seen a better result from any new model. Citation match held roughly steady, and Renner believes the accuracy gain comes from the model better understanding the evidence it finds.